**Finding out whom a member has shared a Plugin with**

The owner of a member-owned Plugin may have shared it with a single member, with an RBAC (role-based access control) Group, or with everyone in the organization. To see those grants, request the Plugin's `shares` path in the Claude API, which puts the most recently granted share first.

```http
GET /v1/organizations/plugins/{plugin_id}/shares
```

This beta endpoint is named List Plugin Shares.